Every week brings Mei-Ling another slow endpoint, profiling task or caching fix for the same search API. She'd like a standing home for all of it and has no earlier session to build on.

She can start a Claude Code project from scratch. Projects, in public beta on Pro, Max, Ultra, Team, and Enterprise plans, are ongoing conversations where Claude starts a worker thread per task.

1. In a browser, go to claude.ai/code/projects/browse. In the desktop app's Code tab, select **Projects** in the left sidebar, in its **More** menu, or in the tabs of **Your library**.
2. Select **New project** or **New**.
3. Fill in the dialog and click **Create project**.

A project should cover one stream of work that keeps growing. For Mei-Ling, that's everything needed to keep this one API under its latency target.